Preparing for a portfolio company's board can draw on several places at once: the company's Drive, updates in Slack and news about competitors. One workflow built with Claude Cowork gathers those three inputs and cross-references them against the previous prep. As Anthropic reported on April 9, 2026, the builder of this board prep workflow was the venture firm Airtree.